Before the lifts open each morning, a ski resort publishes a snow report drafted by an agent. A timer on an office computer starts the session and sends the first instruction, and the report goes missing whenever that machine is switched off.

Claude Managed Agents covers recurring jobs with a deployment. The developer calls the SDK method `deployments.create()` and passes `schedule` along with `initial_events`. From then on, each firing of the schedule creates the session autonomously, so the office computer has no part in starting the run.

For a job with this scheduled shape, the per-session kickoff is skipped entirely. The resort's code no longer creates a session each morning and sends it `user.define_outcome` or `user.message`, which are the two kickoff events for sessions that application code starts itself.